Diego is setting up a native mobile app for a real-estate agency that wants Zoom walkthroughs built in. He searches the public package managers he normally uses for the Zoom Meeting SDK and finds no official copy.

He is looking in the wrong place. The known-limitations reference in the Zoom plugin, a partner-built plugin in Anthropic's knowledge-work-plugins repository, says the Meeting SDK and the Video SDK must be downloaded from the Zoom Marketplace after signing in. For native platforms they are not available on public package managers.

There is one exception: the Web npm packages, which do not need the Marketplace download. A colleague building the agency's browser version could use those. For the native app, Diego goes to https://marketplace.zoom.us/, signs in, and downloads the SDK from there.